`{"id": "claude-opus-5-6", "inference_geo": "us"}` is the `model` override that pins a single Claude Managed Agents (beta) session to US inference. It restates `id` because the override replaces the agent's `model` object in full. The Python SDK call below prints the geo that the response echoes:

```python
session = client.beta.sessions.create(
    agent={
        "type": "agent_with_overrides",
        "id": agent.id,
        "model": {"id": "claude-opus-5-6", "inference_geo": "us"},
    },
    environment_id=environment.id,
)
print(session.agent.model.inference_geo)
```

Other sessions on the same agent are not pinned by this call.